**Benchmarks that run through lunch**

The author of a compression library has a Claude Opus 5.6 agent that writes half-hour benchmark scripts and runs test groups one after another. She wants speed, with numbers she can still trust.

Anthropic's slow-command reminder fits. Her Claude API application sends it as a system message when a command passes 15 seconds, up to once per minute. Its core lines:

```text
Still run every test and check you normally would, just as often, including the slow ones. Split slow commands, such as test suites, into parts that don't depend on each other and run them at the same time in one tool call. When you write a script to check or measure something, make it finish in about a minute, unless you need a longer run to get a reliable answer. Don't save time in a way that could overload the computer, damage the user's project, or make the results less reliable.
```

Independent test groups are to run concurrently, and measuring scripts aim for about a minute, with longer runs allowed when reliability demands them. No test is dropped or run less often, and shortcuts that strain the machine, harm the project or weaken results are ruled out.